**What the lockfile determines in a bare `ant apply`**

`claude-lock.json`, the lockfile that maps each file to the Claude API resource it created, sets the scope when `ant apply` (`ant` CLI 1.30.0 or later) gets no arguments. Every file recorded there is reconciled. Resource files under the lockfile's directory that aren't recorded yet are listed, and the command offers to add them, but that offer appears only at a terminal.

```bash
ant apply
```